A new hire, Lena, was told by her mentor to add the code review add-on that the rest of the team uses with Claude Code. She has the add-on's name written down and wants to install it straight from her shell.

These add-ons are Claude Code plugins, and the `claude plugin` command manages them through subcommands. To install the one her mentor named, Lena runs:

```bash
claude plugin install code-review@claude-plugins-official
```

Here `install` is the subcommand, and `code-review@claude-plugins-official` identifies the plugin. If she sees a teammate typing `claude plugins` with a trailing "s", there is no difference to worry about. Claude Code accepts `claude plugins` as an alias of `claude plugin`, so either spelling reaches the same plugin management command.